To watch the type of each event as a response streams in over Server-Sent Events (SSE), an async Python program awaits the request and iterates with `async for`. A synchronous program drops the `await`, uses an ordinary `for`, and builds `Anthropic()` rather than `AsyncAnthropic()`. In both clients of the Anthropic Python SDK, the switch that turns this on is `stream=True` on `messages.create`.

```python
import asyncio
from anthropic import AsyncAnthropic

client = AsyncAnthropic()


async def main() -> None:
    stream = await client.messages.create(
        max_tokens=1024,
        messages=[{"role": "user", "content": "Hello, Claude"}],
        model="claude-opus-5-6",
        stream=True,
    )
    async for event in stream:
        print(event.type)


asyncio.run(main())
```